`device-change` and `device-permission-change` are the device events of the Zoom Video SDK for Web listed in the partner-built Zoom plugin for Claude. `device-change` fires when devices are added or removed and passes no payload. `device-permission-change` fires when device permissions change and passes two fields: `name`, which is `'microphone'` or `'camera'`, and `state`, which is `'granted'`, `'denied'` or `'prompt'`.

```typescript
client.on('device-change', () => {});

client.on('device-permission-change', (payload: {
  name: 'microphone' | 'camera';
  state: 'granted' | 'denied' | 'prompt';
}) => {});
```